"How long do we really have once a flaw exists?" asks a finance director reviewing the IT team's request to patch software more often. She had assumed attackers needed a long time and a large budget to turn a weakness into a working attack. Anthropic's guide "Zero Trust for AI agents" says that assumption no longer holds. According to the guide, frontier AI models are compressing the timeline between vulnerability and exploit from months to hours. A vulnerability is the flaw itself, and an exploit is the means of taking advantage of it. The guide also says this happens at a marginal cost measured in dollars. On Anthropic's account, both of the director's assumptions have shifted: the window can be hours long, and the added cost is counted in dollars.